A theater company's developer built an MCP server so that staff can ask Claude about rehearsal schedules. He chose OAuth, and his code confirms that each access token was issued for the server. Then a friend outside the company created an account at the same sign-in service, connected, and read the schedule.

A valid token says who someone is, but it doesn't make them staff. Many identity providers, the services that manage user accounts, let anyone sign up. With OAuth, the MCP server's own code decides what each person is allowed to see or change.

A staff-only MCP server must therefore check that each person belongs to a staff group. The developer adds that membership check after the token check, so the schedule tools run only for people in the theater's staff group.